# Loud and quiet incompatibilities in Claude Fable 5.2

Code written for Claude Opus 5 can misbehave on Claude Fable 5.2 in two ways. Some mismatches stop the request with a 400 error. Others let it proceed with less context than the developer intended, so a test that only checks for errors misses them.

## Loud: the request is rejected

*The older computer use tool.* Claude Opus 5 and Claude Opus 4.8 accept `computer_20251124`. Claude Fable 5.2 answers it with a 400 error on every platform except Amazon Bedrock. The replacement is the `computer_toolset_20260801` toolset, and declaring it is half of the work, because the agent loop that carries out the model's actions must be updated for the toolset too.

*An unsupported advisor.* The advisor tool, in beta, pairs the executor (the model handling the request) with an advisor model. A Claude Opus 5 executor can use several advisors, including Claude Opus 5 and Claude Fable 5.1. A Claude Fable 5.2 executor has two options, Claude Fable 5.2 and Claude Mythos 5.2, and any other choice produces a 400 error.

## Quiet: thinking blocks disappear

*A different account.* Thinking blocks hold the model's reasoning from earlier turns. The API drops Claude Fable 5.2 thinking blocks that came from another account. A stored conversation should therefore be replayed through the account that created it, or through one linked to that account.

*A step back to Claude Opus 5.* When a router or fallback hands a Claude Fable 5.2 conversation to Claude Opus 5, the request succeeds, but the API removes the Claude Fable 5.2 blocks first, and the later turns proceed without them. The opposite move is safe: Claude Fable 5.2 reads blocks that Claude Opus 5 wrote.